"We have a strong runtime security requirement, so we can view all calls in and out and potentially jump in and stop if it starts to drift from standards," said Matthew Shorts, head of infrastructure at Cox Communications. Drift could mean straying off-brand or running against Cox's data-protection rules. To keep Claude under the same tooling and governance as Cox's other models, on-prem open-weight ones included, Shorts chose Amazon Bedrock, which built on Cox's existing footprint and matched its security and observability principles. The June 29, 2026 Claude case study reports this.